**Linking a score trend to the edit and the conversations behind it**

A user tuning a Claude app may want to spot a dip on a trend chart, read the diff for that round, and then lay two transcripts next to each other to see what changed. In `/claude-api hillclimb`, all three are available in a single self-contained HTML file, together with an exec-summary table. The file is `report.html` in the flow directory, and this version of it comes from the full viewer, `build-report.mjs`.